**The Helm chart for Claude Platform MCP tunnels mentions Managed mode and External mode. Are those different from programmatic and manual setup?**

They are the Helm chart's names for the same two ways of provisioning the tunnel token and server certificate.

Managed mode is programmatic access, selected by `setup.enabled: true`, and it is the default. The setup component authenticates through Workload Identity Federation and provisions the credentials for you.

External mode is manual provisioning, selected by `setup.enabled: false`. No setup component runs, and you supply the token and certificate as secrets. Because the default is `true`, a deployment that brings its own credentials has to set the value to `false`. MCP tunnels on Claude Platform are in research preview.